The `"default"` form of server-side refusal fallback (beta) decides what happens after a decline by looking at its category. If the category has a recommended fallback model, that model re-serves the request inside the same call. In any other category, the refusal stands. The form is documented for the Claude API and Claude Models on Google Cloud (Anthropic managed) only. The Anthropic C# SDK expresses it on a `client.Beta.Messages` call like this:

```csharp
Fallbacks = new Default(),
Betas = ["server-side-fallback-2026-07-01"],
```